A user following a Claude eval hill-climb in chat wants to learn, after each round, which variant ran, where the test score went and what was altered. The `/claude-api hillclimb` loop packs those three things into one line, such as "v3 test 0.71 -> 0.74, change: <one line>", with the placeholder replaced by a short statement of the change. The score shown is the test score, before and after. This message is the round's headline.